A warehouse operations analyst, Tomás, wants to know which choices appear in a dropdown his company added to its Jira Cloud tickets, so his import tool sends only valid values. He has the field's ID but no single call lists the choices.

In the Jira Cloud REST API, as the jira-api skill in Anthropic's claude-tag-plugins repository lays it out, a select-list custom field's options are defined per context. A context states which projects and issue types the field applies to. The lookup therefore takes two steps.

First he lists the contexts and picks the `contextId` that covers his project and issue type. Then he asks for that context's options:

```
GET /rest/api/3/field/{fieldId}/context
GET /rest/api/3/field/{fieldId}/context/{contextId}/option
```

The second call depends on the `contextId` that the first one returns.